The Claude Mythos family consists of three current models, and only verified organizations can use them. Claude Mythos 5.2 has the alias `claude-mythos-5-2`, Claude Mythos 5.1 has `claude-mythos-5-1`, and Claude Mythos 5 has `claude-mythos-5`. An alias is the recommended model ID for the Claude API. All three are Active under that access condition, and each provides a 1M-token context window and a 128K-token max output, the same limits as the current Fable, Opus and Sonnet models.